**I'm new to running model-written code. How separated is the code execution sandbox from everything else?**

The Claude API's code execution tool runs Claude's commands in a container with several boundaries. It is fully isolated from the host system, and also from other containers. File access is limited to the workspace directory, so code can't reach files outside it.

There is also an account-level boundary: a container is scoped to the workspace of the request, the same way the Files API is scoped. Note the two uses of the word here. The workspace directory is a location inside the container, while the request's workspace is the scope the container belongs to. On the network side, internet access is disabled and outbound requests aren't permitted.